**Q: If one of my tools blows up while the Anthropic Ruby SDK's tool runner is calling it, I expect an SDK error that I have to rescue. True?**

No. The tool runner in the Anthropic Ruby SDK doesn't treat an exception raised by a tool as an SDK failure. The exception becomes a `tool_result` marked `is_error: true`, and that result goes to the model. The repository's CLAUDE.md lists this case among those deliberately kept outside the `Anthropic::Errors::Error` family, the base class for everything the SDK raises on its own behalf. A `rescue` on that class is therefore not where your tool's failure shows up.